**Echoing Claude's closing text after tool calls in PHP**

Consider a PHP page that should display one answer, even though Claude may call a tool or two on the way there. The Anthropic PHP SDK's beta tool runner handles those calls, and one method lets it finish and returns the last message: `runUntilDone()`. The runner itself comes from `$client->beta->messages->toolRunner`, called with named arguments. `$calculateSum` stands for a `BetaRunnableTool` defined beforehand, and only blocks of type `text` get echoed.

```php
$client = new Client();
$runner = $client->beta->messages->toolRunner(
    maxTokens: 1024,
    messages: [['role' => 'user', 'content' => "What's 204 + 96?"]],
    model: Model::CLAUDE_OPUS_5_6,
    tools: [$calculateSum],
);

$finalMessage = $runner->runUntilDone();
foreach ($finalMessage->content as $block) {
    if ($block->type === 'text') {
        echo $block->text, "\n";
    }
}
```